**Walkthrough: one session with a pool company, in order**

This illustrative sequence follows the instructions that the content-strategy skill in Anthropic's Small Business plugin gives Claude. The owner of a pool company opens with "What should I post?"

**First, the QuickBooks pre-flight check.** Going straight to `profit_loss_quickbooks_account`, the call for profit and loss data, would end in a dead-end error if the business profile were incomplete. The skill therefore calls `company-info` first. The industry comes back as "Unknown," so the skill asks the owner what industry they are in, explaining that it needs this to pull the right benchmarks. It saves the reply with `quickbooks-profile-info-update` and only then calls `profit_loss_quickbooks_account`, which succeeds.

**Next, a PayPal interruption.** A call to `list_transactions` returns a 429 error, the sign that PayPal is rate-limiting. The skill waits 30 seconds and retries. Had the call still been blocked, the skill would have told the owner that PayPal is temporarily rate-limited and offered two options: switch to QuickBooks or Square, or continue with partial data.

**Last, the seasonality check.** Industry benchmarks say Q4 is peak retail, and advice to push hard in Q4 anyway is the skill's example of a bad answer. A rule such as "retail peaks in November" is true for many businesses and false for others; by the skill's examples, a tax prep service peaks in March and pool companies peak May–August. The skill sets the Q4 benchmarks aside and confirms with the owner: "Do your sales match May–August peak?" Claude is instructed always to ask a question of this kind about assumed seasonality.